InvokeModel is the Amazon Bedrock API that both the Anthropic SDK and the `ant` CLI call on the `bedrock-runtime` endpoint. It finds the betas for a Claude request in a body array named `anthropic_beta`, and it does not read them from a header. A body that turns on the `compact-2026-09-04` beta (compaction on demand) therefore contains this field:

```json
"anthropic_beta": ["compact-2026-09-04"]
```

With the Anthropic Python SDK, the names passed in `betas` are placed in the request body for you.